Kenji maintains an internal wiki table showing which team uses which Claude Code configuration, in priority order. He updates it by hand after asking around, and it is usually out of date.

He can generate it from the Claude Compliance API. When an organization's group-based managed-settings assignment list for Claude Code is replaced, `GET /v1/compliance/activities` returns an `org_claude_code_managed_settings_assignments_updated` activity. Its `ranked` array holds the new list in rank order:

```json
{
  "type": "org_claude_code_managed_settings_assignments_updated",
  "ranked": [
    {"group_id": "rbac_group_...", "profile_id": "cmsp_..."}
  ]
}
```

In each entry, `group_id` is the tagged ID of the user group and `profile_id` is the tagged ID of the settings profile. Kenji's script should preserve the array order, since that order is the ranking. Because `ranked` is optional, the script also has to cope with a record that lacks it.